**Are there common excuses that won't get a feature past privacy triage in Anthropic's legal plugin?**

Yes. The use-case-triage skill, part of the privacy-legal plugin in Anthropic's claude-for-legal GitHub repository, sorts a data processing activity into PROCEED, PIA REQUIRED, DPIA MANDATORY or STOP. It names five edge cases that neither exempt an activity from that triage nor earn it PROCEED automatically. Four are things people say: "it's anonymized", "we already do something similar", "just a pilot" and "the vendor handles all the privacy". The fifth is inferred data or derived attributes, such as a score computed about an individual. A PIA is a Privacy Impact Assessment, and a DPIA is the mandatory assessment under GDPR.